**How to Use the Zoom Plugin When a Cobrowse Integration Needs Drawing and Highlighting**

These steps apply to the partner-built Zoom plugin for Claude, stored at `partner-built/zoom-plugin` in the GitHub repository anthropics/knowledge-work-plugins.

1. Install the directory as a local Claude plugin. The plugin manifest is at `.claude-plugin/plugin.json`, and the bundled Zoom MCP (Model Context Protocol) connectors are defined in `.mcp.json`.

2. If the bundled MCP servers will be used, first export bearer tokens for the Zoom surfaces that Claude should use. The plugin's README shows these variables:

```bash
export ZOOM_MCP_ACCESS_TOKEN="your_zoom_user_oauth_access_token"
export ZOOM_DOCS_MCP_ACCESS_TOKEN="your_zoom_docs_mcp_access_token"
export ZOOM_WHITEBOARD_MCP_ACCESS_TOKEN="your_zoom_user_oauth_access_token"
```

3. When the product choice is still open, run `/start`. It is one of the plugin's slash workflows, which are implemented as skills under `skills/`, and it takes a Zoom app idea and routes it to the right product and build path.

4. For annotation in the Cobrowse SDK, open the Annotation Tools example of the `cobrowse-sdk` skill, at `skills/cobrowse-sdk/examples/annotations.md`. Its guidance is that drawing and highlighting are allowed by turning on the annotation settings at the point where the SDK is initialized. Plan the change in the initialization step of the integration.

5. Look up the specifics elsewhere. The Annotation Tools example shows no initialization code and names no individual settings. It refers readers to two official references, "Features (official)" and "API (official)".

6. Should the integration break, the plugin offers the `/debug-zoom` workflow for triaging a broken Zoom integration.